**Sandbox rejection message for fallback credit tokens**

```text
fallback_credit_token: cannot be redeemed from a sandbox with restricted network access; retry without it
```

A developer sees this 400 `invalid_request_error` when the retry was sent by code in a sandbox with limited networking. The token in question is the credit token of fallback credit, a Claude Platform beta (`fallback-credit-2026-07-01`) for retrying a refused request on another model without a second caching charge. It can't be redeemed from that sandbox, so the request must be resent without it.